**`remoteControlAtStartup` and `preferredNotifChannel`**

`remoteControlAtStartup` is a Claude Code setting that connects Remote Control automatically when a session starts. `preferredNotifChannel` chooses whether task completion is signaled with a terminal bell or a desktop notification. Both keys belong to the remote, desktop and notifications group, and both can go in any settings file: user (`~/.claude/settings.json`), project (`.claude/settings.json`), local (`.claude/settings.local.json`) or managed.